A clinical professor supervising eight students worries that a drafting tool could let a letter reach a client before anyone licensed has looked at it. She wants to know what stands between a draft and the mailbox.

The client-letter skill in the legal-clinic plugin of Anthropic's claude-for-legal repository treats sending a letter to a client as a consequential action. Its gate is the supervision workflow described in the `## Supervision style` section of this configuration file:

```
~/.claude/plugins/config/claude-for-legal/legal-clinic/CLAUDE.md
```

A second safeguard reinforces that workflow: the Part 0 role check, which confirms that a licensed supervising attorney owns the clinic setup. The professor chooses the supervision style, and the skill holds to the rule that every letter clears review before it leaves the clinic.